**Why a OneLogin SSO login can miss its Claude seat**

Two separate processes connect OneLogin to a Claude organization. SCIM provisioning creates the person's seat ahead of time, and SAML single sign-on (SSO) identifies the person when they log in. Claude joins the two by email address, which is its primary identifier, and it accepts only an exact string match.

OneLogin configures these processes independently, in different tabs of the Claude app. Its user profiles keep Username and Email as distinct fields that may hold different values, so each process can draw on a different field. In one common pattern, the SCIM Parameters tab maps the email attribute to Username, which might be an employee ID or a short name, while the SAML attribute statement sends Email. The seat is then recorded under one string and the login arrives with another.

This scenario concerns Enterprise plans and Console organizations that use SCIM provisioning. Team plans have no SCIM provisioning, so it does not arise there.

A person affected by the mismatch may see one or more of four symptoms:

- **"Account creation is blocked."** SSO authentication succeeds, but Claude finds no matching provisioned account. When the organization restricts organization creation, which is the recommended setting, the person cannot get in at all.
- **A free personal account.** Without that restriction, the person bypasses the organization and creates or lands on a free personal account rather than the provisioned seat.
- **"Please confirm your email."** The email shown in the SSO callback differs from the one typed at login.
- **A Claude Code failure.** The Claude Code CLI reports an email mismatch error during its authentication flow.